**I approved the bid, so why is quote-build in Claude for Manufacturing stopping on a line with no geometry estimate?**

A yes to the bid is not a yes to Gate 3, the estimator's sign-off on the line. In what the skill calls Chain 1, such a line needs Gate 3 too. If `rfq-to-quote` is running or an intake form was loaded (saved earlier or not, whatever its bid decision), and no Gate 3 entry names the line at this revision, Claude shows its operation list and tolerance reading and waits, computing no hours or price for that line in that turn. Your yes goes in `gates_passed`, under the routing's revision if the line has none. A price counter on an already released quote does not ask again.